**Q: Brokers send us more material than we can read. What does the Private Equity plugin for Claude do with inbound deals?**

Its `deal-screening` skill is built for a quick first pass on inbound deal flow. The Private Equity plugin's listing in the Claude marketplace says that the skill screens CIMs (confidential information memorandums), teasers, and broker materials against the fund's investment criteria. The work has three steps. The skill extracts key deal metrics from the material, runs a pass/fail framework, and then outputs a one-page screening result. The yardstick is the fund's own investment criteria. This skill handles deals that arrive at the firm; finding new targets belongs to a separate skill in the plugin, `deal-sourcing`.